Part numbers keep vanishing from a PC-building advisor. After the history is condensed, the summary says that a motherboard was chosen but omits the exact model, so a later memory-compatibility question cannot be answered. Weeks of upgrade talk then make the chat long a second time.

The advisor uses compaction on demand, a beta Claude API feature (header `compact-2026-09-04`, top-level `compaction` parameter) that replaces older turns with a summary returned as a compaction block. It handles both problems.

When the default summary drops something that a later turn needs, the developer can write a custom summarization prompt, for example one that asks for every part number. That prompt replaces the default one rather than adding to it, so it should state everything the summary must hold.

A conversation that already starts with a compaction block can be compacted again when it grows long again.